A sales coordinator normally pastes the team's daily market comment into a chat channel, but today a senior colleague wants a formal file. She wonders which formats are available and how long the piece may run. Step 4, Output, of the morning-note skill settles both questions. The skill belongs to the earnings-reviewer plugin in Anthropic's anthropics/financial-services repository. It produces Markdown text for distribution by email or Slack, and a Word document if formal distribution is needed. Her usual post is the Markdown case and today's request is the Word case. The note is kept to 1 page maximum, and the skill gives its reason in a few words: "PMs and traders won't read more", PMs being portfolio managers.